A single-player agent is an AI agent that operates as an extension of the individual who uses it. The Claude Academy course Building Effective Human-Agent Teams defines it by two traits: it has the credentials its user has, and it knows what its user knows. The contrasting type is the multiplayer agent, which operates as itself.